**Q: Someone told me the Cookbook's synthetic data approach only works if you seed it with sample values first. True?**

That's mistaken. The Claude Cookbook notebook "Generate synthetic test data for your prompt template" (August 16, 2024) contains two data-generation prompt templates. One is formatted on the assumption that the user has already provided example values for the variables, the `{{double-brace}}` placeholders in the prompt being tested. The other makes no such assumption and covers the case with no examples. Both serve the same purpose: taking a user-submitted prompt template and having Claude construct values that fill its variables. You can therefore generate test cases whether or not you have samples.